**Q: Am I right that `k12-lesson-plan-creation` prints the full wording of the academic standard only one time?**

You are. The output contract for the skill, in Anthropic's repository anthropics/k12-teacher-skills, says to quote the standard verbatim exactly once. Other places that mention a standard, such as prerequisite grounding and forward connections, use a short reference instead: the standard's code plus a gist of ten words or fewer. The contract says never to re-paste the full standard text. This sits among the skill's brevity rules, which ask documents to include what a teacher needs to teach the lesson and to leave out what merely demonstrates rigor.